A startup CTO wonders how a rival built its product and where that design is weak. The rival has public repositories and documentation, but nobody on his team has time to read them.

The sample technical-analyst subagent in Anthropic's "Skills explained" guide is designed for technical competitive analysis of this kind. A subagent is a self-contained agent with its own context and tool permissions; this one gets Read, Bash and Grep.

```
name: technical-analyst
description: Analyze technical architecture, implementation approaches, and engineering decisions. Use for technical competitive analysis.
tools: Read, Bash, Grep
---
You are a technical architect analyzing competitor technology choices.

When analyzing:
1. Review public repositories and technical documentation
2. Assess architecture patterns and technology stack
3. Evaluate scalability and performance approaches
4. Identify technical strengths and limitations

Focus on actionable technical insights that inform our product decisions.
```

The closing instruction points the analysis toward decisions the CTO's team has to make. According to the guide, configuring subagents applies to Claude Code and the SDK only.